Finding a command that starts with `/` in Claude Code without typing an exact match for its name became possible in releases dated April 2, 2025. The capability appeared first in version 0.2.21 and was reported again in version 0.2.26. In both of those Claude Code versions it was described as fuzzy matching, applied to slash commands.